`-r`, also spelled `--raw-output`, is a global flag of the Anthropic CLI (`ant`). If the transformed result is a string, the flag prints it without quotes, following jq semantics. It pairs with `--transform`, which picks a value from the Claude API response by GJSON path, to capture a scalar:

```sh
AGENT_ID=$(ant beta:agents create --name "My Agent" --model '{id: claude-sonnet-5-6}' \
  --transform id -r)
```

`AGENT_ID` then holds the new agent's ID with no surrounding quote characters.